**Connection (Claude Tag federated access)**

**Connection** is the word used on Claude Tag's federated access pages and on their console screens. It refers to a gateway, a cloud role, or an authorization server that Claude reaches with a token instead of a stored key. The similar term connector means a service Claude Tag reaches with a credential of its own, such as an API key.